# Bug hunt: three faults in a file-analysis request

The Python SDK snippet below should have `claude-opus-5-6` check an inventory file with the Claude API's code execution tool, which runs code in a sandboxed container. Find what is wrong.

```python
response = client.messages.create(
    model="claude-opus-5-6",
    max_tokens=4096,
    messages=[{"role": "user", "content": "Do the totals in inventory.json look right?"}],
)
```

**Fault 1: the file was never uploaded.** Your own data reaches the container through the Files API, so `client.files.upload` comes first. JSON is among the types that the Python environment can process, alongside CSV, Excel (.xlsx, .xls), XML, JPEG, PNG, GIF and WebP images, and text files such as .txt, .md and .py.

**Fault 2: the message only mentions the file by name.** The user content has to be a list that includes a `container_upload` block with the uploaded file's ID, next to the text instruction.

**Fault 3: the tool is missing.** The request needs the entry whose `type` is the dated version and whose `name` is `code_execution`. Calculations, uploads and generated files all use this same entry.

The wording can be firmer too. `claude-opus-5-6` runs code for explicit requests to "run," "compute," or "execute," and asking outright is the way to get code on a borderline request.

```python
from pathlib import Path
import anthropic

client = anthropic.Anthropic()
file_object = client.files.upload(file=Path("inventory.json"))

response = client.messages.create(
    model="claude-opus-5-6",
    max_tokens=4096,
    messages=[{
        "role": "user",
        "content": [
            {"type": "text", "text": "Do the totals look right? Run code to verify this."},
            {"type": "container_upload", "file_id": file_object.id},
        ],
    }],
    tools=[{"type": "code_execution_20250825", "name": "code_execution"}],
)
```